A measured latency search, which weighs many latency changes to a Claude API workload on an eval, opens with a baseline run that contains no candidate change. Only the current setup takes part, and it runs twice, side by side, over the same tasks. Whatever gap appears between the two runs is the noise, measured both in seconds and in quality. With those figures in hand, the search's decision rules can be written with their numbers filled in.